Guidance on valuing a company by Discounted Cash Flow (DCF), by Trading Comparables or by Precedent Transactions is collected in one file of Anthropic's financial-services repository on GitHub. The same file also has a part on Valuation Reconciliation. It sits in the equity-research vertical plugin, among the references of the initiating-coverage skill, at `plugins/vertical-plugins/equity-research/skills/initiating-coverage/references/valuation-methodologies.md`.